# Annotated Trace: One Task, Three Locations

An agent on Claude Managed Agents (beta) is asked to check a library's changelog, patch a file, and open a ticket. It runs in a `limited` cloud environment. Each step below notes where the work happens and what constrains it.

**Throughout: the agent loop.** The loop that drives the session runs on Anthropic's servers and is deliberately kept out of the sandbox. The tool set, permission policies, and budget that you set are its limits.

**Step 1: `web_search` finds the changelog.** This tool also executes on Anthropic's servers. It answers to its own domain list and to your organization's web search and web fetch settings in the Claude Console. Because the environment is `limited`, the environment's allowed hosts apply too.

**Step 2: `web_fetch` opens the page.** The location and the kinds of limits match step 1, with `web_fetch` using its own domain list. One further rule applies: `web_fetch` opens only a URL that has already appeared in the session. A URL that has not yet appeared stays closed even when its domain is permitted.

**Step 3: the file tools edit code, and `bash` runs the tests.** Only this step happens in the sandbox. Environment networking, the tool set, and permission policies govern it.

**Step 4: a custom tool opens the ticket.** A custom tool runs in your application, which makes your code its limit. The tool's permission policy counts as an additional limit if your code acts on the outcome of each call.